**TypeScript tool runner: can `run` just `return input.a + input.b`, or return a plain object?**

Encode the value as a string first. In the tool runner (beta in Anthropic's SDKs), a string returned by a tool becomes a single text content block. Structured data, such as a number or a JSON object, needs converting before you return it. In the TypeScript SDK, use `String(...)` for a number and `JSON.stringify(...)` for an object:

```typescript
// a number
return String(input.a + input.b);

// a JSON object
return JSON.stringify({ temperature: "20°C", condition: "Sunny" });
```

The same rule applies in the Python SDK, where the equivalents are `str(...)` and `json.dumps(...)`:

```python
return str(a + b)

return json.dumps({"temperature": "20°C", "condition": "Sunny"})
```